**Checking that a tool list is being read from cache**

After adding `cache_control` to the final entry of `tools` in a Claude Messages API request, a developer can verify caching by watching the tool-definition tokens move between two usage fields. They are counted as a cache write on the first call and as a cache read on following calls, as long as those calls fall inside the cache lifetime. The write is reported in `cache_creation_input_tokens`, and the read in `cache_read_input_tokens`.